At a materials company, research IT lead Arjun knows that the lab staff use Claude's science tooling daily, yet the science line in his token breakdown seems low. His Claude Enterprise organization pulls the legacy endpoint `GET /v1/organizations/analytics/usage_report` with an API key that has the `read:analytics` scope, grouped with `group_by[]=product`.

In the `product` field, `science` is Claude Science. Use of the Claude Science plugin in chat and Cowork can be reported under `chat`, `cowork` or `chat_cowork_unified` (Cowork's features inside claude.ai chat) instead. The `science` row may therefore leave out the work of researchers who use the plugin from chat or Cowork, and Arjun should say so when he shares the number. If he builds a new integration, it should use `GET /v1/organizations/analytics/usage` in the Usage and Cost Analytics API.